**A `caching` tweak that breaks turn twelve**

Eleven turns into a Claude Mythos 5.2 conversation on the Claude API, a developer alters `caching` on the beta advisor tool, and the next request returns a 400. Switching the advisor's `model` or deleting the tool would have had the same result, because each change invalidates the thinking blocks in the history. The request passes only if it and all later ones set `thinking.block_binding.prefix_mismatch_behavior` to `"drop_block"` (beta `thinking-binding-controls-2026-08-01`). The rejection comes from the history-editing check, which applies to every account on this model and on Claude Opus 5.6, Claude Sonnet 5.6 and Claude Fable 5.2.